# `service_key_created` (Claude Compliance API activity type)

`service_key_created` is logged when a new org service key is created, and Anthropic's Compliance API returns it from `GET /v1/compliance/activities`. Its fields for the key are:

- `key_name` (string): the human-readable name of the key.
- `service_name` (string): the service that the key belongs to.
- `is_service_created` (boolean): whether the org service was implicitly created in the same request.
- `scopes` (optional array of strings): the scopes granted to the key.
- `service_key_id` (optional string or `null`): the ID of the created key.